Leave `ANTHROPIC_SERVICE_ACCOUNT_ID` out if you like: the setup component for MCP tunnels on Claude Platform (research preview) does not require it. During `setup init`, which authenticates through Workload Identity Federation, the component derives the service account from the federation rule. An environment like this one covers the variables needed for authentication:

```bash
export ANTHROPIC_FEDERATION_RULE_ID=<rule-id>
export ANTHROPIC_ORGANIZATION_ID=<organization-id>
export ANTHROPIC_IDENTITY_TOKEN_FILE=<token-file>
```